A warehouse inventory assistant called the Claude API without trouble until the infrastructure team rotated the identity provider's signing keys. Now each sign-in ends in `401 authentication_error`.

The assistant uses Workload Identity Federation, where Anthropic verifies the workload's JWT against the issuer's JSON Web Key Set (JWKS). The token exchange returns this 401 when the JWKS fetch fails, when the JWKS is stale, or when the JWT was signed with a key that the JWKS does not contain.

The remedy depends on the issuer's JWKS mode:

- **`inline`**: update the issuer with the rotated keys.
- **`discovery` or `explicit_url`**: confirm that the JWKS endpoint is reachable on port 443.

This warehouse registered its issuer in `inline` mode and never updated it after the rotation. Its new tokens carry a signature from a key that is absent from the JWKS, so the developer updates the issuer with the new keys.